A solo in-house lawyer at a small startup has nobody to pass issues up to since her manager left. She asks her AI governance tool to remove the list of people that serious matters get sent to.

The `/ai-governance-legal:customize` skill in Anthropic's anthropics/claude-for-legal repository tells Claude never to delete a section of the practice profile. When a user wants something removed, Claude is to set it to `[Not configured]` and explain what that means for the plugin's behavior.

Her case matches the skill's own example: "Removing your escalation chain means `/use-case-triage` will flag escalation-worthy items but won't route them to a specific person." The escalation chain remains in the profile as `[Not configured]`. Triage keeps marking items that deserve escalation, with no named recipient attached.